A podcast host wants a three-part clip in which each part shows him from a new angle, so each part needs its own edited still. It might look efficient to make all three stills at once and review them together. The QuickDesign skill (anthropics/claude-plugins-community) tells Claude not to work that way. For multi-segment video pipelines, Claude pauses at every segment's banana edit, meaning the Nano Banana image that serves as that segment's reference for Seedance video generation.

The order is fixed: generate one edit, show it, get approval, render Seedance for that segment, and only then move on to the next segment's edit. Firing all the edits in parallel and presenting three references at once is what the skill rules out. For the host, that means three separate approvals, one before each segment's video render.